**Onboarding notes for Claude Enterprise admins: what members need to hear about file checks**

When an organization turns on file checks, attaching a file on claude.ai works differently for its members. File checks are an Inference hooks feature, in beta for Claude Enterprise organizations. Some organizations, such as those on a HIPAA-ready Enterprise plan, can't use them. A member briefing should make four points.

1. **Timing.** A file's details go to the organization's AI security server at the moment of attachment. Members may assume that nothing happens until they send the message, so admins should state this directly.

2. **What is sent.** The request, called a file frame, carries the file's metadata and sensitivity labels. It identifies the member by ID, email address and group names, each when available. It names the app that the member used and includes the conversation ID if the app sends one. The file's content is included only if **Send file content** is on.

3. **Where it applies.** Files attached in a chat (the unified Claude experience included) or in a project are covered, also in Claude Desktop and the mobile apps. So are connector attachments that are stored as files, such as images. A plain text or code file that the app reads itself is an exception, and the new version of projects isn't checked or isn't always checked. An upload type that isn't listed as covered might not be checked.

4. **What a refusal looks like.** The file isn't sent, and the member usually gets a message. After a deny, it's usually the server's `deny_reason` followed by the organization's custom blocked prompt message. Some screens and older app versions can show a general error or no text. The member might have to remove the file before the typed message can be sent.